**Self-test: true or false on sizing Claude API cost levers**

A lever is a change that lowers Claude API spend, and its savings ceiling is the most it could save. Judge each statement before reading the answer.

**1. Batch processing can save up to half of the whole bill.**
False. The 50% applies only to standard-tier spend on traffic whose response nobody is waiting for. Requests already running as batch and requests with someone waiting are excluded. The discount should be confirmed on the Pricing page.

**2. A service that sends mostly unique content in each request has little to gain from prompt caching.**
True. Unique per-request payload can never be cached. An application that is already well cached also has a small caching ceiling.

**3. Input hygiene is sized from all input spend.**
False. Its ceiling is only the share of input spend that goes to reference material, tool schemas or oversized media and that could be removed or deferred.

**4. Savings from lowering effort or changing Claude models should be given as one number.**
False. They are carried as a range, because the cost in quality is unknown until the project's eval runs. The range comes from applying Anthropic's published tradeoff curves, found on the Cost Optimization page, to the places where spend is most concentrated. These changes trade intelligence for cost and need the owner's explicit acceptance.

**5. A cost review that recommends nothing has failed.**
False. On a small bill the honest shortlist may be empty. "Nothing here is worth changing" is a successful finding, and it should be reported plainly.